**Questions and answers on Anthropic's "Zero Trust for AI agents"**

*Do frontier AI tools favor defenders or attackers?*
Anthropic's guide says that both move faster. Defenders who take up the tools find and fix bugs more quickly. Attackers accelerate either by adopting the tools themselves or by waiting for defenders' patches and reverse-engineering them into exploits.

*Are existing access controls enough for AI agents?*
The guide says they are not. Traditional access controls won't prevent an agent from misusing permissions that it legitimately holds.

*What does monitoring have to take into account?*
It needs to account for attacks that are designed to succeed through persistence rather than exploitation, according to the guide.

*What does the framework do for regulated industries?*
For regulated industries, including healthcare, finance, and government, Anthropic says the framework verifies the actions agents take, grants them the minimum necessary permissions, and contains the damage when a compromise occurs.

*Can an organization treat the guide as compliance assurance?*
No. The guide shows how to apply Zero Trust to agentic deployments while addressing current threat vectors, and it reflects Anthropic's current thinking on agent security architecture. In its own words, it is "offered as a framework for your own evaluation, not as legal, compliance, or security assurance for any particular environment." That limit covers readers in regulated industries as much as anyone else.